`config.json` stores session credentials for a Zoom Video SDK project on Linux, and the Zoom plugin's `video-sdk/linux` skill says to place it in the `bin/` directory. It has three fields: `session_name`, `token`, which holds a JWT, and `session_psw`, an optional password. The JWT is generated with Zoom Video SDK credentials from marketplace.zoom.us.

```json
{
    "session_name": "your-session-name",
    "token": "your.jwt.token",
    "session_psw": "optional-password"
}
```